**Decision guide: matching a question to the Notion webinar on Claude Code**

Notion's partnership with Anthropic on AI-assisted development is the subject of "Building with Claude Code: Inside Notion's AI development workflow", a webinar available on demand on claude.com. Its page lists four things that viewers will learn, and each answers a different question.

**If the question is about strategy,** the relevant topic is Notion's infrastructure priorities for GenAI (generative AI) and how the company approaches AI development.

**If the question is about integration,** the webinar covers how to use Claude Code with Notion through MCP, which is the means of connection that the page names.

**If the question is about product history,** one topic deals with Notion's experience as a Claude Code design partner and the feedback that shaped the product.

**If the question is about routine practice,** the session addresses how engineers at Notion use Claude Code in their daily workflows.

Two further details help in judging fit. The first is the model version: the practical insights on offer concern using Claude Sonnet 4.5 to transform how developers work, so a viewer should read the material with that model in mind. The second is the format, which consists of live demos and conversation, with the perspective coming from Notion's engineering leaders. Ben Kraft, MJ Felix and Sharabesh Ramesh speak for Notion, and Wyatt Horan of Applied AI speaks for Anthropic.